An operations lead at a video game studio notices a deprecation label on the call that her nightly job uses to read an MCP tunnel's certificates. With a release two days away, she needs to know whether the job is about to break.

The job calls List Tunnel Certificates, the Admin API beta endpoint at `GET /v1/organizations/tunnels/{tunnel_id}/certificates`. Existing integrations like hers keep working during the migration window, as long as they send `anthropic-beta: mcp-tunnels-2026-05-19` and hold the `org:manage_tunnels` scope. That allowance is temporary, because the endpoint will be removed after the window.

She can leave the header and scope untouched while the window is open and schedule the rewrite. The successor is `/v1/tunnels` on the Claude API, which uses the `mcp-tunnels-2026-06-22` header and a WIF token with the `workspace:manage_tunnels` scope.